**Fields of `provider_config` for AWS and GCP**

`provider_config` in the Claude Compliance API activity `org_external_storage_created` describes a bucket that an organization registered as External Storage, and its fields depend on the cloud provider. The AWS form has the type `"aws"`, an `account_id` for the AWS account that owns the bucket, a `bucket_name` and a `region`. The GCP form has the type `"gcp"`, a `bucket_name`, a `project_number` for the Google Cloud project that holds the bucket, and a `region`. The `type` field is optional in both forms.